Fixing a symptom while missing the root cause, blocking legitimate input, and cutting off a dependent service are predictable ways a generated security patch can go wrong. They explain why a person must own every patch even when a model wrote it. Thorough validation beforehand is meant to lighten that person's review, freeing developers for matters the model may not know about, like incoming changes and code style. Anthropic takes this position in its Claude Opus guide, "Using LLMs to secure source code."